The no-plugin baseline in Claude Code's `claude plugin eval` repeats a case's runs without the plugin. This yields two scores: `WITH`, from the set of runs called the with-arm, and `W/OUT`, from the without-arm. Their difference, `Δ`, is what the plugin contributed. When a case scores 1.0 in both arms, the plugin isn't what made it pass. Not every case gets both arms; some run the with-arm only.